**Q: Is "zva" really one of the trigger phrases for the Zoom plugin's Virtual Agent skill? I think I saw it in there.**

Yes. The `build-zoom-virtual-agent` skill, part of the partner-built Zoom plugin for Claude in the GitHub repository anthropics/knowledge-work-plugins, lists four trigger phrases, and "zva" is the second. They appear in the front matter at the top of the skill's SKILL.md file:

```yaml
triggers:
  - "virtual agent"
  - "zva"
  - "virtual assistant sdk"
  - "knowledge base sync"
```

The wording differs between entries: the first uses "agent", the third uses "assistant", and the fourth names a task, knowledge base sync, without mentioning the Zoom Virtual Agent product at all.